`after_id` and `before_id` are the pagination parameters of a second cursor scheme in the Claude API. Message Batches, Models and several Admin API endpoints accept them, and their responses return `has_more`, `first_id` and `last_id`. On those endpoints these fields take the place of `page` and `next_page`, which most list endpoints of Claude Managed Agents (beta) use.